A language-tutoring startup reviewed its test suite while writing it last month. Now the team plans to run every case through the Claude API, paying for all the calls, and afterward to tune the tutor's prompt round by round. The lead asks whether last month's review still counts.

The review should be repeated. An eval health audit checks that an eval (cases, harness and grader) is sound, and it should run once more at two points: before the first full paid pass, and before round 1 of a hillclimb, the loop of changing a prompt or configuration to raise the score. This applies whether the eval was newly built or brought in from elsewhere. A broken eval yields confident numbers that mislead, and a hillclimb multiplies that misdirection.